**Exact casing of the tool-fragment property**

*Short and to the point:* Anthropic PHP SDK, streaming from Claude. The SDK has `maxTokens` and `outputTokens`, so by the same camelCase logic the tool input chunk should be `partialJson`, yes?

*Answer:* No. The name is `partialJSON`, with J, S, O and N all uppercase. The property sits on the `InputJSONDelta` delta type, whose class name capitalizes `JSON` the same way, and it holds one fragment of tool input as that input arrives.

```php
if ($event instanceof RawContentBlockDeltaEvent && $event->delta instanceof InputJSONDelta) {
    echo $event->delta->partialJSON;
}
```

That snippet goes inside the `foreach` over the stream. On `->beta->messages`, swap in the `Beta`-prefixed event and delta classes from `Anthropic\Beta\Messages`.